**Our cleanup script sent `"budget": null` to a Claude Managed Agents session by accident. I'd like to put the cap back. Just send the old value again?**

Sending it again won't restore the cap. On UpdateSession (`POST /v1/sessions/{session_id}`), `null` removes the session's `budget`, its spending cap, and removal is one-way. The session is now in the same position as one created without a budget: a budget can never be added after creation.

If the work needs a cap, create a new session that has a budget from the start. For sessions that still have one, change the amount and don't remove it; the new value must exceed the list cost consumed so far, and it is in cents ("500" is $5). These beta requests need `anthropic-beta: managed-agents-2026-04-01`.